The outcome "Your CA was revoked" is followed in a Claude Enterprise MCP tunnel check when no certificate or token is unknown but your own certificate authority (CA) was revoked. Calls fail until the CA is replaced. The Owner proceeds in this order:

1. If a connect token leaked, have new connect tokens deployed.
2. Ask the engineer to follow "If the CA was revoked."